A disabled member of the beta browser toolset is a browser operation that is turned off, for example `navigate` switched off through the driver's `configs` option. In the Anthropic Python and TypeScript SDKs, a call from Claude to such a member is refused by the SDK itself. The refusal comes before any code in your driver, the class that operates the browser, gets to run.